**Ever since I typed my own scopes into our gateway SSO config, people have to log in again whenever the token expires. It was fine before. What did I break?**

Most likely you dropped `offline_access`. When `scopes` is unset in the `inferenceGatewayOidc` object of Claude Desktop on 3P (third-party deployments), the browser sign-in asks for `openid profile email offline_access`. Once you supply your own list in ID-token mode (`bearerTokenType` of `id_token`, the default), the app does not add `offline_access` for you. Without it, users sign in again every time the token expires.

Put it in the string yourself:

```json
"scopes": "openid profile email offline_access"
```

Automatic appending through `appendOfflineAccess` applies to access-token mode. The key is deprecated in favor of `inferenceIdpOidc` but keeps working.